**First time wiring Postgres into self-hosted Claude Managed Agents. I see a database URL and a "control" database URL. Must I provide both?**

Only the first is mandatory. With `store.backend: postgres`, `store.database_url` (`CMA_STORE__DATABASE_URL`) holds the PostgreSQL connection string. It is required and has no default value.

`store.control_database_url` (`CMA_STORE__CONTROL_DATABASE_URL`) is the connection string for the server's own upkeep connections, its heartbeat being one example. Leave it unset and it takes the value of `store.database_url`. Provide it only when you want those upkeep connections to use a different connection string. Both settings apply solely to the `postgres` backend, and neither is used with `memory`.